List Bundle Credentials and Get Bundle Credential are the two Claude Tag endpoints in Anthropic's beta organization API for reading the credentials a Bundle holds.

```
GET /v1/organizations/claude_tag/bundles/{bundle_id}/credentials
GET /v1/organizations/claude_tag/bundles/{bundle_id}/credentials/{credential_id}
```

The first lists the Bundle's credentials, newest first by `created_at`. The second returns one credential. Neither endpoint returns a secret.